# Is the alert real? First checks in the incident-investigate skill

The `incident-investigate` skill belongs to the claude-tag-oncall plugin in Anthropic's claude-tag-plugins GitHub repository. Its reference file, `references/checklists.md`, holds two investigation lists, "Is it real?" and "Common measurement traps". Claude is directed to work through whichever list applies whenever a number is surprising, and to do so before posting that number as a finding.

The first list covers ways a healthy system can produce an alarming graph. A throughput or success metric that drops to zero has two readings: the service stopped, or the agent or exporter that reports the metric stopped. Telling them apart requires a second signal for the same service that is collected independently, such as the load balancer's request count, a downstream consumer's intake, or host-level CPU. When that second signal is flat and normal, suspicion falls on the metrics pipeline rather than the service.

A red monitor also says little about duration. With a 15-minute evaluation window, a monitor can remain red ten minutes after a two-minute blip has ended, so the checklist calls for reading the raw series at native resolution and stating how long the condition actually held. Claude should check at the outset whether the signal has already recovered, say so immediately if it has, and then decide whether it still needs explaining.

Two further checks concern how data is gathered. Traces and some log indexes are sampled, and error paths are often sampled at a higher rate than success paths, so ratios should not be computed across differently sampled sources. A synthetic check failing from one probe location counts as a probe problem until a second location or a real-user signal agrees.